**Pointing at files in Claude Code**

Pointing at files is the habit of telling Claude Code which file matters whenever the developer already knows it. It is not required, because Claude can search the codebase on its own. The benefit is efficiency: naming the file is faster and uses fewer tokens than a search. Paths are referenced with `@`, as in `@src/auth/login.ts`. When the location is unknown, Claude can still be left to find it.